**Q: Setup for the road trip planner finished with no errors. How do I confirm it really provisioned correctly?**

Make two checks. First, open `claude-lock.json`, the lockfile that `ant apply` writes for Anthropic's road trip planner quickstart. It should list four resources: the environment, the vault, the reviewer agent and the planner agent. Second, retrieve the planner agent and inspect its multi-agent roster:

```bash
ant beta:agents retrieve --agent-id "$(jq -r '.resources["./agents/roadtrip-planner.md"].id' claude-lock.json)" --transform multiagent
```

The `jq` expression pulls the planner's ID out of the lockfile, and `--transform multiagent` shows its `multiagent` configuration. The output should include the reviewer's ID and version in the roster.